The `build-zoom-meeting-sdk-app` skill in the Zoom plugin of anthropics/knowledge-work-plugins warns about CSS conflicts with the Zoom Meeting SDK on the web. A global reset such as `* { margin: 0; }` breaks Zoom's UI, so the skill advises scoping an app's styles to its own container. It contrasts the two approaches this way:

```css
/* BAD */
* { margin: 0; padding: 0; }

/* GOOD */
.your-app, .your-app * { box-sizing: border-box; }
```